**What does `claude plugin eval` actually do?**

It runs a plugin's eval suite, meaning the set of evaluation cases for that plugin, against Claude Code. The results come back scored and reproducible, and you get them in two forms: JSON and an HTML report. The claude.com changelog describes it in one sentence: "The claude plugin eval command runs a plugin's eval suite against Claude Code and returns scored, reproducible results as JSON and an HTML report." You invoke it from the command line.

```
claude plugin eval
```